A new developer at a boatyard inherits a note saying that Claude checks prompts with the yard's own server, yet he can't reach the settings for it anywhere. He fears he must rebuild everything.

His predecessor probably turned off **Allow for your organization** in **Data and privacy** settings. For Inference hooks, a Claude Enterprise feature, that switch stops all checks and makes the Inference hooks settings unavailable. Nothing needs rebuilding: the endpoint configuration, custom headers and signing secret are kept, just as they are when only **Enforce verdicts** is off. His role matters as well, since only an Owner or Primary owner can configure the feature.

Restoring it takes two steps. Turning **Allow for your organization** on brings the settings back and clears a tripped circuit breaker, but forces **Enforce verdicts** off. Once the AI security server is ready, **Enforce verdicts** must be turned on again.